Which threads need stopping before they are archived? In a Claude Managed Agents (beta) multiagent session, only the running ones do, and `user.interrupt` is the event that stops them. A subagent that has paused for a tool approval or a custom tool result is already treated as idle, so the client may archive it as it stands. That paused state is named `requires_action`. The shortcut does not extend to a thread of an open dynamic workflow run, which stays unarchivable until the run is no longer open.